**Extra fields on a returned Claude Tag Bundle credential**

*I'm modeling the credential response as a typed struct. Beyond what I sent, what comes back?*

The Claude Tag API (beta, Claude Enterprise organizations only) adds seven fields to a credential in a response. Three are strings: `type`, whose value is always `bundle_credential`; `id`, the credential's ID, prefixed with `apc_`; and `bundle_id`, the ID of the Bundle. One is a Boolean: `read_only`, which is `true` when the credential is read-only.

The remaining three are RFC 3339 timestamps. `created_at` records when the credential was added, `updated_at` when it last changed, and `last_used_at` when it was last used. Make `last_used_at` nullable in your struct, because it's `null` until the first use.